Amazon Bedrock, Vertex AI and Microsoft Foundry are the platforms an organization considers when it plans how to deploy Claude Code at enterprise scale. All three fall under the topic of Claude Code enterprise deployment. A platform team following the rough sequence in Claude Academy's AI-native SDLC playbook reaches this topic tenth and then moves on to enterprise network configuration.